`The page cursor has expired.` opens a 400 error from the Claude Platform Compliance API's local session messages endpoint, `GET /v1/compliance/apps/sessions/local/{session_id}/messages`. Its cursors expire 24 hours after the walk began, a walk being one pass through the pages.

```text
The page cursor has expired. Restart the walk without a page parameter; results will reflect the current retention boundary.
```

Restart with no `page` parameter. The new walk uses the retention boundary in effect at its start, so messages that aged out of the retention period meanwhile are no longer returned.